Engineers who deployed a Claude Enterprise MCP tunnel with Argo CD, Kustomize or plain `kubectl apply` may hit a leak response step with no instructions for their tool. In that gap they follow the Helm version. Those on Docker Compose work from the deployment directory of the install. These defaults hold unless a step overrides them, and on Helm they mean the file `values.yaml` and the name `mcp-tunnel`, or the install's own name if it was given a different one.